**Correct opt-in, correct thread, zero deltas**

A developer opens a subagent's thread stream in Claude Managed Agents (beta) with `event_deltas[]` set properly and still receives no incremental text. One cause is a worker that does nothing except report back to the coordinator. Only plain assistant messages are streamed as previews, and such a worker writes none. Its report leaves the thread as an `agent.thread_message_sent` event, a cross-thread message that previews never include.